SEP-1319, the Model Context Protocol (MCP) proposal created on 2025-08-08, preserves compliance across its restructuring of the specification. The old structure defined payloads inline, as in this TypeScript definition:

```ts
export interface CallToolRequest extends Request {
  method: "tools/call";
  params: {
    name: string;
    arguments?: { [key: string]: unknown };
  };
}
```

The new, decoupled structure replaces the inline object with `params: CallToolRequestParams`, a named schema holding the same `name` and `arguments` fields. Both structures result in identical JSON payloads, so an MCP client or server that complied with the old one remains compliant with the new one.